**Snapshot: what a Claude developer had on July 10, 2024**

Freezing the Claude Platform on a single day shows the order in which its tools arrived. The day chosen here is July 10, 2024.

| Item | Status that day | Date of the release note |
|---|---|---|
| Prompt generator in the Developer Console | Available | May 10, 2024 |
| Claude Sonnet 3.5 | Available | June 20, 2024 |
| Automatic test case generation | One day old | July 9, 2024 |
| Output comparison mode | One day old | July 9, 2024 |
| Deprecation of the Claude 1 models | Not yet announced | September 4, 2024 |

**Writing a prompt.** The Developer Console, Anthropic's web interface for developers, had offered the prompt generator for two months. The tool helped a developer guide Claude to produce a high-quality prompt tailored to a specific task.

**Testing it.** Two Console features were brand new. One used Claude to generate test cases for a prompt automatically. The other, output comparison mode, set the outputs of different prompts next to each other.

**Choosing a model.** Claude Sonnet 3.5 had been out for twenty days. It could be reached through the Claude API, Amazon Bedrock, or Vertex AI, and its launch note described it as Anthropic's most intelligent model yet.

**Still ahead.** A team running a Claude 1 model on this day was eight weeks away from the deprecation announcement, which Anthropic made on September 4, 2024. The Claude 1 and Instant models were retired on November 6, 2024.